The input-hygiene ceiling is the most that trimming input tokens could save on a Claude API workload. It is measured as a share of input spend: the portion going to reference material, tool schemas, or oversized media that input-token hygiene levers would either remove from requests or defer. Only what those levers would act on counts toward it. Input hygiene belongs to the free wins, the group of levers that lower cost without lowering output quality.